The 2026 State of AI Agents Report, a guide on claude.com, found that a majority of organizations, 81%, planned to move beyond simple task automation toward more complex AI agent projects in 2026. Enterprises led this shift, with 87% reporting such plans. The report's chapter "The path forward" headlines the finding as "8 in 10 businesses plan to implement more complex agents in 2026."